**Turning an organization ID into a key label**

Take the Anthropic organization ID, leave off `org_`, and write the remaining UUID in lowercase. Putting `anthropic-org-` in front of it and giving it the value `true` produces the organization label that Claude's customer-managed encryption keys (CMEK) require on a Google Cloud KMS key. A team bringing a key it already has must add this label before going further. The finished form is:

```text
anthropic-org-<ORGANIZATION_UUID>=true
```